**Our Admin key only has `read:plugins`. Is that enough for a release pipeline to ship a brand-new plugin to our Claude Enterprise members?**

No. Publishing goes through the Plugins API endpoint `POST /v1/organizations/plugins`, which needs an Enterprise Admin API key with the `write:plugins` scope. With that key, one request creates the organization-owned plugin together with its first version and returns the plugin object. The first version becomes the served version, meaning the one members are given, so you make no separate promote call. Your files must meet the API's upload requirements. The Plugins API works only for Claude Enterprise organizations: Claude Platform (Claude Console) organizations and organizations with HIPAA readiness enabled can't use it.